**Replacement for `temperature`, `top_p` and `top_k`**

`temperature`, `top_p` and `top_k` are removed in Claude API version `2026-10-21`, where sending them returns a 400 error. Anthropic's recommended replacement has two parts. Omit the parameters from the request, then use prompting, meaning the instructions written to the model, to guide its behavior. Omitting them also avoids the 400 error that non-default values cause on earlier API versions with Claude 4.7 and later models and Claude Mythos Preview.